Overnight, an agent prepares irrigation schedules for a chain of golf courses and asks a more capable model to look over its plan before finishing. The developer feared that one failed review would lose the night's work, and drafted code to restart the whole job in that case.

The restart code guards against something that does not occur. In Claude Managed Agents (beta), that review is an advisor consultation, enabled through the `advisor` member of the agent's `multiagent` block, for example `{"type": "enabled", "model": "claude-opus-5-6"}`. A consultation that fails never fails the agent's turn. The agent is given a generic notice and continues. The same holds when a consultation is abandoned by a `user.interrupt` that carries the advisor thread's `session_thread_id`. A session-level `user.interrupt` is different, since it halts every thread, the primary included.